`defaultShell` is a Claude Code setting that selects the shell for commands you type with the `!` prefix in the input box, which Claude Code runs directly and adds to the session. It accepts `"bash"` or `"powershell"` and is allowed in any settings file. The default is `"bash"`, except on Windows when Bash isn't available, where it is `"powershell"`. The `"powershell"` value works only while the PowerShell tool is on.

```json
{
  "defaultShell": "powershell"
}
```